The restock skill in Anthropic's Small Business plugin tells Claude to deliver the reorder plan in the format the owner has stored, and never to default to a markdown file. Claude is to check `Output preference` in the `## Business context` block, a shared style guide rule kept in `../../shared/artifact-style.md`. The default format is a visual artifact. If the stored preference is "best for skill," the visual artifact is used as well, because the output is a buy decision, not prose.